While reading old script output, Viktor, an operations engineer at a brewery, finds two long strings on each line and cannot tell which is the bot and which is the project space it was taken out of.

The prefixes tell him. In the response of the Claude API's Delete Service Account Workspace Member endpoint (`DELETE /v1/organizations/workspaces/{workspace_id}/service_accounts/{service_account_id}`), both IDs are tagged. The `service_account_id` field holds a service account ID of the form `svac_...`, and the `workspace_id` field holds a workspace ID of the form `wrkspc_...`.

A value beginning with `svac_` is therefore the service account, and one beginning with `wrkspc_` is the workspace. Both are the IDs named in the delete request, so they show what was asked for. If the target was the implicit default-workspace membership, that membership persisted despite the 200.